An electrical contractor wants to know how he could tell, months from now, whether an odd number in his report is real or the result of a broken link to his job system. The build-connector skill in Anthropic's Small Business plugin has Claude cover this when it hands over a custom connector. Its sample message lists three warnings: token expiry, vendor API changes, and this one:

```
  - If work orders ever show as zero and that seems wrong, it's probably this,
    not your data.
```

The skill calls that third line the important one. It teaches the owner to recognize the failure instead of trusting a wrong answer. With that warning, the contractor knows that an unexpected count of zero records probably points to the connector rather than to his data.